Adding a second value to a filter widens a result, while adding a second filter tightens it. That follows from how the beta Usage and Cost Analytics API on Claude Platform combines conditions: any one of a filter's values may match (OR), yet every filter in the request must match (AND). One filter holds no more than 100 values. Over HTTP, each value gets its own entry in the query string, written with brackets as in `models[]=claude-opus-5-6`.